Office managers are happy to let a scheduling agent read calendars, but a person must sign off before it cancels anyone's meeting room. The developer wonders where that checkpoint fits.

Claude Managed Agents (beta) has it built in. A session can pause when the agent calls a custom tool, which is one your own system runs, or when a permission policy requires confirmation of a tool call. Both cases follow one sequence:

1. The call arrives as an `agent.custom_tool_use`, `agent.tool_use`, or `agent.mcp_tool_use` event.
2. The app reads the call's `evaluated_permission` (`evaluatedPermission` in Java and PHP, `EvaluatedPermission` in C# and Go). A value of `ask` calls for a `user.tool_confirmation` event. If the call is to a custom tool and is allowed, the app runs the tool and sends `user.custom_tool_result`.
3. The session continues once every blocking call is resolved.

An approved custom cancellation therefore takes two events: the confirmation and the result.